A developer runs a warehouse-dispatch assistant whose sessions rely on system messages. She moves the agent to a Claude model released after her server version, and those messages are no longer enabled. She suspects her cloud provider and considers switching.

Switching providers wouldn't change the default. On a self-hosted Claude Managed Agents server, `system.message` events are off by default for a model newer than the server's release. That holds for every `inference.provider` value: `anthropic`, `bedrock`, `vertex`, `foundry` and `gateway`.

The setting to review before turning the events on is `system_message_supported`, which belongs to model entries in the server's settings. If she adds a model entry for the newer model, she also sets its `effort_default`, because otherwise the model can inherit an earlier model's default effort level. Either settings change is followed by a server restart.